Suppose an IAM statement for Claude Platform on AWS allows `aws-external-anthropic:GetUserProfile` but names a workspace ARN as its `Resource`. That statement grants no access to `GET /v1/user_profiles/{id}`. The fix is to write `Resource: "*"` in place of the workspace ARN. The cause is scope: every user profile action, from `CreateUserProfile` to `CreateUserProfileEnrollmentUrl`, applies at the account level, in the same way that `ListWorkspaces` does.